**Q: We're about to connect a second place our invoices live. I assume invoice-chase then rescores everybody under some new system, and my reliable customers might start getting tougher emails?**

That assumption is mistaken: there is no new scoring system. In the invoice-chase skill of Anthropic's Small Business plugin, adding invoice sources puts more invoices in scope, but the tone-matching stays the same. The skill's reference on additional sources, `v2_sources.md`, lists this under what doesn't change: "Good payers get gentle, repeat-late payers get firm, and the scoring is unchanged". Firmness continues to follow payment history, so a good payer receives a gentle reminder and a customer who is repeatedly late receives a firm one.